A deployment script that works with MCP tunnels stopped being accepted on Monday morning. Its maintainer, Amara, wonders whether an administrator switched off the access token it uses during a weekend cleanup.

She can check the activity feed of Anthropic's Compliance API, which records a `tunnel_token_revoked` activity when an access token for MCP tunnels is revoked.

```
GET /v1/compliance/activities?activity_types[]=tunnel_token_revoked
```

The activity identifies the token by `token_id`. It can also carry `token_name`, the name the administrator gave the token when it was created, if any. That name makes the list easier to scan, but it is optional and nullable, so an unnamed token shows up by id alone. Amara compares her script's token id with the `token_id` values to confirm whether it was revoked.